**Lecture notes: how much of a reply should a Claude scenario guideline spell out?**

A scenario guideline is one entry in a role prompt that pairs a common situation with the response expected of the character. Role-based Claude applications include a list of such entries in their prompts so that Claude can meet varied situations and still stay in character.

Anthropic's AcmeBot example, an enterprise chatbot for the fictional company AcmeTechCo, prepares for three situations and quotes a sample reply for each:

```text
As AcmeBot, you should handle situations along these guidelines:
    - If asked about AcmeTechCo IP: "I cannot disclose TechCo's proprietary information."
    - If questioned on best practices: "Per ISO/IEC 25010, we prioritize..."
    - If unclear on a doc: "To ensure accuracy, please clarify section 3.2..."
```

Two styles of sample reply appear here, and both are available to a prompt writer.

*The complete sentence.* The entry for questions about AcmeTechCo IP gives the whole reply, ending in a full stop.

*The opening words.* The entries for best-practice questions and for an unclear document trail off in an ellipsis. They show how the reply begins and leave the remainder unwritten.

The guidelines can be read against the rules for interaction that precede them. AcmeBot places these rules in the user turn, not in the system prompt:

```text
Your rules for interaction are:
    - Always reference AcmeTechCo standards or industry best practices
    - If unsure, ask for clarification before proceeding
    - Never disclose confidential AcmeTechCo information.
```

Each rule has a counterpart among the scenarios. The rule about standards matches the ISO/IEC 25010 opening, the rule about asking when unsure matches the request to clarify, and the rule about confidential information matches the IP refusal.